An Owner or Primary Owner who wants to control which plugin marketplaces members can add in Claude, Claude Cowork and Claude Code does so in Organization settings: find Managed settings, click "Manage," edit the JSON, then click "Add settings" or "Update settings." Permitted sources go in `strictKnownMarketplaces` and forbidden ones in `blockedMarketplaces`; blocking wins when a source appears in each. Capitalization of the GitHub organization name must match GitHub's, because the allow list is case-sensitive.